Lena runs finance for a small beverage distributor. The CEO wants executive slides on the month's results, but nobody has built the variance workbook yet. The actuals exist only in the general ledger, which her company keeps in NetSuite.

Claude Cowork has a NetSuite connector for this case. When no variance workbook exists yet, it pulls the actuals straight from the general ledger (GL). Lena connects it under Customize → Connectors in Cowork, and she controls its permissions and access.

The NetSuite connector is optional for building variance slides. In a month when her analyst has already finished the workbook, Lena can do without it, because Cowork can build the headline, drivers and outlook slides from the workbook itself.